SEP-2164, a Model Context Protocol (MCP) proposal created on 2026-01-28, surveyed how MCP SDKs reported a missing resource at that time. Among the 8 SDKs with built-in resource handling it found four different codes:

| Code | Name | SDKs |
| - | - | - |
| `-32002` | custom RESOURCE_NOT_FOUND | C#, Rust, Java, Go, PHP |
| `-32602` | InvalidParams | TypeScript |
| `-32603` | INTERNAL_ERROR | Kotlin |
| `0` | generic | Python |

The proposal standardized on `-32602` and said that SDKs should update to it.